Extended thinking gets turned off for a request in two situations on Claude Platform, even with thinking type `"enabled"` set. In the first, the request's final assistant turn doesn't start with a thinking block, and the API serves it with thinking off. In the second, the response is prefilled, on a model that accepts prefill, and it is likewise served with thinking off. Under this deprecated setting, models such as Claude Haiku 4.5 think at the start of each assistant turn that isn't prefilled.